**Quality assurance and quality control compared**

Section 10.1.8 of the NIH/FDA Phase 2 and 3 protocol template, included in the clinical-trial-protocol skill in Anthropic's healthcare GitHub repository, is titled Quality Assurance and Quality Control. It briefly describes a trial's plans for quality management, which the template defines as "the system for assessing the quality of processes within a system." Quality management is the wider term, and it encompasses both quality assurance (QA) and quality control (QC).

The template separates the two by the kind of problem each addresses.

| | Quality assurance (QA) | Quality control (QC) |
|---|---|---|
| Example of an issue | Correcting procedures that are not in compliance with the protocol | Correcting errors in data entry |
| What a site's Standard Operating Procedures (SOPs) should state | Who is responsible for addressing QA issues | Who is responsible for addressing QC issues |

The example wording offered for Section 10.1.8 shows quality management at work. Each clinical site performs internal quality management of study conduct, data and biological specimen collection, documentation and completion, and an individualized quality management plan describes how the site does it. QC procedures begin with the data entry system, and data QC checks are generated to run on the database. When data are missing or anomalous, the matter is communicated to the site or sites for clarification or resolution. This wording is offered as a guide, to be customized as needed.

Section 10.1.8 also sets a requirement on oversight. Regular monitoring must be performed according to International Conference on Harmonisation Good Clinical Practice (ICH GCP), and so must an independent audit, if one is conducted.